To get a tool call from Claude Sonnet 5.5 or 5.6, Claude Opus 5.5 or 5.6, Claude Mythos 5.1 or 5.2, or Claude Fable 5.1 or 5.2, ask for it in the prompt and send `tool_choice: {type: "auto"}`. Adding `strict: true` gives schema-valid arguments, and structured outputs are an alternative. Forcing the call is unsupported, in Batches and `count_tokens` as well. Both forms below draw the Claude API's 400 `tool_choice: type "tool" and "any" are not supported for this model.`

```json
{"tool_choice": {"type": "any"}}
```

```json
{"tool_choice": {"type": "tool", "name": "get_weather"}}
```